Leila, a freelance technical writer, is drafting a short guide for a client whose staff want to check their phone activity from Claude. She needs the exact count of tools and the precise names of the ones that begin with "get_my".

The Claude marketplace listing for RingCentral Phone, a plugin for managing personal RingCentral communications, names 24 tools. The first is `about_ringcentral_mcp_tools`. Seven tools follow with the "get_my" prefix:

```
get_my_call_activity
get_my_call_insight
get_my_call_recording_metadata
get_my_communication_inbox
get_my_message_detail
get_my_phone
get_my_sms_thread
```

Three of the seven names start with `get_my_call`. The remaining sixteen tools in the listing have names starting with `list_`, `message_store_` or `platform_`. Leila can copy the names into her guide as they stand.